Barstar paired with its own partner barnase (PDB 1BRS) was the scale control in the Binder Gauntlet back-test, a different target from the PD-L1 construct used for the other entries. The pair scored 0.89 on ipSAE, the screen's interface-confidence measure, in both ESMFold2 configurations. Because no alignment exists for barnase, the full configuration ran in single-sequence mode, and Protenix was not run on this pair for the same reason.